**If I volunteer to facilitate an MCP Working Group or Interest Group, does that make me a maintainer? And who has to appoint me?**

Nobody has to appoint you, and it doesn't make you a maintainer. SEP-1302, the Model Context Protocol governance proposal created on 2025-08-05 and preserved as a Final historical record, describes Facilitator as an informal role into which anyone can self-nominate. The job is to help shepherd discussions and collaboration within the group, whether it's a Working Group (focused on solutions) or an Interest Group (focused on problems).

The role does not result in a maintainership role across the MCP organization. Core Maintainers can also modify any group's list of Facilitators at any time.